# Worked example: notify a user when a Managed Agents session goes idle

A team runs Claude Managed Agents sessions and wants two reactions: tell the user when a session goes idle, and alert the on-call engineer when a vault credential fails to refresh. They receive webhooks, the state-change POSTs that Anthropic sends to their endpoint, in a Flask app that uses the beta webhooks and sessions methods of the Anthropic Python SDK. The functions `notify_user` and `alert_oncall` are the team's own.

```python
import anthropic
from flask import Flask, request

client = anthropic.Anthropic()
app = Flask(__name__)
seen_event_ids = set()


@app.route("/webhook", methods=["POST"])
def webhook():
    try:
        event = client.beta.webhooks.unwrap(
            request.get_data(as_text=True),
            headers=dict(request.headers),
        )
    except Exception:
        return "invalid signature", 400

    if event.id in seen_event_ids:
        return "", 204
    seen_event_ids.add(event.id)

    data = event.data
    match data.type:
        case "session.status_idled":
            session = client.beta.sessions.retrieve(data.session_id)
            notify_user(session)
        case "vault_credential.refresh_failed":
            alert_oncall(data.vault_credential_id)

    return "", 204
```

Verification comes first. If `unwrap()` raises, the request gets `"invalid signature", 400` and nothing else runs.

Deduplication follows. Suppose the idle event is delivered, then retried. Both requests have the same top-level `event.id`, because that ID belongs to the event and not to the attempt. The second request returns 204 early, and the user is notified once.

Dispatch uses `event.data.type`, and each branch reads the ID field named for its resource: `data.session_id` for the session and `data.vault_credential_id` for the credential. The session branch calls `client.beta.sessions.retrieve()` because the payload holds only the event type and resource IDs. The current state of the session has to be fetched.